Claude Fable 5.1 and Claude Fable 5.2 have their own prompt cache rule: keep the 5-minute cache warm with keep-alive (refresh) requests when pauses run for minutes, and use the 1-hour duration when pauses approach an hour and few pass it. On Claude Fable 5.2, keep-alives cost about 4.5% to 19% less than the 1-hour cache in Anthropic's tests. The 1-hour cache won only with a 45-minute pause before every turn, by about $0.12 USD on a session of 5 bug reports.